Reading proxy logs, a network administrator called Ines sees her team's extra token header on some Claude Code traffic and missing from the rest. She wants to know exactly which requests carry it.

The header comes from `customHeadersHelper`, a Claude Code setting (v2.1.341 or later) that runs a command to generate HTTP headers. Claude Code attaches those headers to model requests, and that includes model requests that do not go to your gateway. When the key is set in a managed settings file or an MDM policy, the headers also go on Claude apps gateway requests, such as sign-in.

Other traffic goes without them: MCP, WebFetch, plugin marketplace and telemetry requests are examples. Ines should also know that a request carrying the headers does not follow redirects, which matters if her gateway answers with one.